**A contractor left while our live Linked billing app has a change under review. Any risk in deleting him from the testers today?**

Yes, and it can reach customers. Removing a person from a Linked billing app's **Test users** list ends every connection to the app that they approved. During a live app's change review, those connections can include one to a customer's organization.

The effect is quick: new requests that bill the affected organizations typically stop within about 10 seconds, refused with `user_profile_billing_not_authorized`. The removal needs no **Save changes** click after you confirm **Remove** in the Claude Console, so work out which organizations he approved before you confirm. Linked billing belongs to Claude Platform OAuth, which is in beta.